An admin has to switch the feature on before members of a Team or Enterprise plan can use Anthropic's scientific research product. Those two plans, together with Pro, Max and Ultra, make up the list on which the product is offered. Across all of them it carries beta status, and its name is Claude Science.